"Make each flashcard short, friendly and well organized" is what a language-learning app's prompt says, and the cards that come back from Claude are laid out in several different ways. The developer's next idea is to add more adjectives to the instruction.

A better move is constraining with examples, which means showing Claude a sample of the output wanted. Anthropic's prompting guidance rates this as more effective than abstract instructions. The developer swaps the description for one model card:

```text
Output following this example format:

<card>
  <word>gato</word>
  <meaning>cat</meaning>
  <sentence>One short Spanish sentence using the word.</sentence>
</card>

Now, make cards for "perro" and "casa" using this format.
```

If the app instead needs JSON that follows a schema, structured outputs is the recommended feature, unless the developer needs more flexibility than a schema allows.